# Design Note: How Official MCP Extensions Are Governed

**Problem.** Before SEP-2133, the proposal created on 2025-01-21, the Model Context Protocol (MCP) had no process for proposing or adopting extensions, the optional additions to its specification. Governance, expectations on implementations and the way the specification should reference extensions were all left open.

**Goal.** The proposal aimed for a lightweight framework with a governance model and a presentation structure. Extensions would be optional and composable, letting the community experiment with new capabilities while the core protocol stayed stable and no implementation was forced to adopt them.

**Structure.** Official extensions are grouped by area into extension repositories. Each is a repository in the modelcontextprotocol GitHub organization whose name starts with `ext-`, such as `ext-auth` or `ext-apps`. The core maintainers create them at their discretion, for areas like auth, transport or financial services.

**Roles.**

- *Core maintainers* create extension repositories and appoint their maintainers. They hold ultimate authority over official extensions and are able to modify, deprecate or remove any of them.
- *Repository maintainers* are identified in the repository's MAINTAINERS.md. They are responsible for the repository and the extensions inside it, and day-to-day governance is delegated to them.
- *A working group or interest group* guides an extension's development and gathers community input. An official extension SHOULD have one associated with it.

**Status.** SEP-2133 is Final and records the design as accepted. Later changes are found in the current MCP specification and its changelog.